Who makes sure that a `cd /tmp` from one turn still applies when Claude asks for `cat test.txt` in a later turn? The developer's application does. It owns the shell, and it is responsible for maintaining that session between turns so that the directory and environment variables persist. This arrangement follows from the design of the Claude bash tool: it is a client tool, and its bash session state is client-side rather than held by the Claude API.